The Open Targets connector for Claude can be used to browse genetic studies, including genome wide association studies (GWAS). For a prompt like "Do you have any GWAS evidence for PSEN1? What studies are there?", the Open Targets Platform can provide a list of studies and credible sets containing PSEN1. Variant-level information, study metadata and links to original publications come with them, and the user can query these results further.